`zoom-video-sdk-linux_x86_64.tar.xz` is the archive of the Zoom Video SDK for Linux on x86_64. The Qt5 dependencies guide in the Zoom plugin of Anthropic's knowledge-work-plugins repository unpacks it with `tar -xf` as the first setup step, then changes into the `zoom-video-sdk-linux_x86_64` directory, where the rest of the Qt5 setup continues.

```bash
tar -xf zoom-video-sdk-linux_x86_64.tar.xz
cd zoom-video-sdk-linux_x86_64
```